**Q: We just got an Elastic Cloud organization and I'm new to all of this. Can the Elastic plugin for Claude help me get the CLI working and bring my teammates in?**

Yes. The Elastic plugin for Claude has a skill named `cloud-onboarding`, whose job is to onboard an Elastic Cloud organization. It begins with setup: it configures the Cloud context and the API key for the `elastic` CLI, and it establishes a default region. After that it turns to people, inviting users and assigning them roles on Serverless projects. Those roles can be predefined ones or custom ones. Creating the Serverless projects themselves belongs to a different skill in the same plugin, `cloud-provisioning`.